**Q: What does my client have to send before a Claude Managed Agents agent can write its own workflows and run them?**

Send the beta header `managed-agents-2026-04-01`. The feature you're describing is called dynamic workflows: the agent writes a workflow, which is a program that runs many agents and combines what they return, and then starts a workflow run, which is one execution of that program. Dynamic workflows are in beta on every model, so the header is required whichever model your agent uses. You also turn the feature on or off with the `workflows` setting (`Workflows` in C# and Go) in the agent's `multiagent` block (`Multiagent` in C# and Go).